**Two practices for a better call prep draft**

An example file and an uncertainty request both improve a call prep draft in Claude Cowork. Dropping an example the user likes into the working folder, the folder Claude reads from and writes to, lets Claude match the user's structure and voice. Adding "flag anything you're not confident about" to the prompt shows the user where to look first when reviewing the draft.